**Using Claude Fable 5.1 or Claude Mythos 5.1 with an advisor**

With `claude-fable-5-1` or `claude-mythos-5-1` as executor (the request's top-level `model`), the Claude API's beta advisor tool takes only `claude-mythos-5-2`, `claude-fable-5-2`, `claude-mythos-5-1` or `claude-fable-5-1` as the advisor. Both executors reject forced `tool_choice`, the setting that compels a tool call, so the prompt has to nudge the executor to consult its advisor. A valid tool definition for either executor:

```json
{"type": "advisor_20260301", "name": "advisor", "model": "claude-mythos-5-2"}
```